**Planning TTLs for Claude Files API uploads in Go: ten minutes for scratch files, six months for reference docs, extended later when needed. Workable?**

None of those three parts fits. In the Claude API Go SDK, the `ExpiresInSeconds` field of `anthropic.FileUploadParams` sets when a file expires, and it takes a whole number of seconds from 3,600 (1 hour) to 7,776,000 (90 days), counted from the upload. Ten minutes falls below the minimum, and six months exceeds the maximum. Extending is out as well, since the expiry can't be changed after the upload.

Your scratch files could use `ExpiresInSeconds: anthropic.Int(3600)`, the shortest value allowed. Expiry is not a guaranteed-deletion control, and a message that references an expired file fails. `client.Files` with no beta header needs SDK 1.65.0 or later.